**Troubleshooting: MCP tunnel token rotation on the Claude Admin API**

These entries cover `POST /v1/organizations/tunnels/{tunnel_id}/rotate_token`, the deprecated Admin API endpoint that replaces an MCP tunnel's token. A connector is the component that uses the token value to connect.

**A connector fails to connect after a restart.** Check whether the token was rotated while the connector was running. Rotation invalidates the previous token for new connections, so a connector restarted afterward must use the new value. Update the connector with the token that the rotation call returned.

**A connector is still connected after rotation.** This is the expected behavior. Established connections are left intact, and only new connections are affected by the invalidated token.

**The call returns HTTP 403.** Read `error.details.error_code` in the response body. This endpoint can return the code `sandbox_egress_restricted` with status 403. Like any method, it can also return the general HTTP errors, so inspect the body instead of relying on the status alone.

**An existing integration's request is rejected.** Compare its beta header and scope with the pair that applies to this endpoint: `anthropic-beta: mcp-tunnels-2026-05-19` and `org:manage_tunnels`. That pair keeps existing integrations working only during the migration window.

**You are unsure how long the endpoint will last.** It will be removed once the migration window is over. Its successor is `/v1/tunnels` on the Claude API.